**My matter is in a state other than Delaware, New York or California. I figure the claim-chart skill just runs with its baseline elements and starts mapping. True?**

That isn't how it works. The claim-chart skill in Anthropic's claude-for-legal repository tells Claude to confirm the civil element list with the user before mapping any evidence to it, whatever the jurisdiction. For a jurisdiction outside Delaware, New York and California, Claude is also told to ask a specific question: "Does your jurisdiction's pattern instruction add / drop / reword any of these?" If you answer yes, the skill says to use your version of the elements in place of the baseline.